Inside a coroutine, which form of file input is described as async-safe for a Claude Files API upload? A path object. The developer supplies the location, and the Anthropic Python SDK (0.124.0 or later, no beta header) reads the contents itself.

```python
async def store(client, name):
    uploaded = await client.files.upload(file=Path(name))
    print(f"Size: {uploaded.size_bytes} bytes")
```

In this function `client` is an `AsyncAnthropic` instance. The argument may be a `pathlib.Path`, as written, or any other `PathLike` passed as `file`.